A huge token discrepancy worth very little money lands near the bottom of the list, though it is still shown, because ordering always follows fiat gap rather than token gap. Rows sort by absolute fiat gap and groups by absolute net fiat gap, both descending. Grouping is by asset symbol (`asset.symbol`), with the net fiat gap in each header, unless the user asks for wallets (`belongsTo.identifier`). This layout comes from tres-recon-gaps, the reconciliation gap skill in the TRES Finance plugin for Claude Code.